Priya, a backend engineer, has been picking up Anthropic's coding tool by trial and error and copying tips from coworkers. She would rather follow organized lessons, but she sees two similar course titles and wonders where each one lives.

Claude Academy has two courses named for Claude Code. "Claude Code 101" sits in the "Start your journey" group, with 12 lessons and a listed time of 1.5 hr. "Claude Code in action" sits in a different group, "Learn the products", with 9 lessons and a listed time of 1 hr. Both include 1 quiz and award a completion badge. Because they appear under separate headings at academy.claude.com/courses, Priya has to look in both groups to find them. Taking the pair amounts to 21 lessons and 2.5 hours.